Consider two sessions in the Claude Managed Agents beta, one created with a spending cap and one created without. The first keeps its options open, since its cap can later be changed or taken off. The second stays uncapped for good, because a cap cannot be added after creation. A developer who wants to limit spending therefore sets the limit in the create request, using the optional `budget` object, which the C# and Go SDKs call `Budget`.